**Who must cancel Claude Pro or Max by hand after a domain is claimed**

An employee who bought Claude Pro or Max through the Apple App Store needs to open their Apple ID settings and cancel the subscription there when their company claims its domain. Other paid Pro and Max subscriptions end automatically at the 30-day deadline, with a prorated refund plus a refund of remaining usage credits. The difference exists because canceling App Store subscriptions is not supported by domain claiming, the Claude Enterprise feature that migrates personal accounts into an organization's workspace.